# Incident review: two image errors in a browser use agent on the Claude API

An illustrative agent built on Claude's browser use toolset returns page screenshots inside `tool_result` content. It failed in two different ways, and the team at first treated them as one bug.

**Failure one: a validation error on the first screenshot.** The team had assumed that the API would shrink large captures, as it normally does with oversized images. That behavior does not extend to screenshots and zoom images returned to the computer use or browser use toolsets. A `tool_result` image beyond the model's resolution limits is rejected, so the application has to resize it first. (Other images can opt into rejection through the image block's `transformations` field.)

**Failure two: an `invalid_request_error` referring to "many-image requests".** The newest turn held a single screenshot, but the request held more than 20 images. The count covers every `image` block sent, including those resent from earlier turns and those nested in `tool_result` content. Past 20, a stricter dimension limit governs every image in the request, and a large reference mockup from the opening turn broke it. The error message gives the current limit in pixels.

**Corrective actions**

1. Resize each screenshot to the model's limits before returning it.
2. Keep both dimensions of every image at or below 3,000 px, or hold requests to 20 image and document blocks; either works on all platforms.
3. On Amazon Bedrock or Claude Models on Google Cloud (Google managed), count PDFs and other document blocks toward the 20.
4. Choose capture size deliberately. High-resolution support (Claude 4.7 and later) helps screenshot understanding and computer use, at up to roughly three times the visual tokens of a standard-tier model. Downsample where the detail is unneeded; pre-resizing also cuts latency and simplifies coordinate-based workflows.